**`Ctrl+U`, `Ctrl+Y`, and `Ctrl+L` in Claude Code**

`Ctrl+U` changed meaning in Claude Code 2.1.111 (April 16, 2026). Before that release it deleted text back to the start of the line; afterward it cleared the entire input buffer. `Ctrl+Y` restored the cleared text. `Ctrl+L` was extended in the same version: it still cleared the prompt input, and it now also forced a full redraw of the screen.